Mastodon Posts Skills - Automations.app is a plugin listed in the Claude marketplace. Automations.app made it, and it bundles 12 practical Mastodon Agent Skills intended for organic posting in the fediverse. Each skill is a named unit aimed at one task, for example mastodon-media-alt-text for image descriptions or mastodon-content-warning-review for content warnings.